**Users of my app drop in new documents partway through a task. Do I have to start a fresh Claude Managed Agents session every time the set of files changes?**

You can keep the session you have. Claude Managed Agents (beta) includes a session resources API for changing the files of a session after it has been created, including while it is running. The Python SDK exposes three methods for it:

- `client.beta.sessions.resources.add()` attaches an uploaded file to the session.
- `client.beta.sessions.resources.list()` returns the resources on the session.
- `client.beta.sessions.resources.delete()` removes one.

Each resource has an `id`, returned when it is added or listed, and deletes use that ID. A session supports up to 500 files.